**`client.skills` (Anthropic TypeScript SDK)**

`client.skills` is the Anthropic TypeScript SDK namespace for skills, with four direct methods. `create` sends POST /v1/skills and `retrieve` sends GET /v1/skills/{skill_id}; each returns a `Skill`. `list` sends GET /v1/skills and returns a `SkillsPageCursor`. `delete` sends DELETE /v1/skills/{skill_id} and returns a `DeletedSkill`. A skill ID is the first argument of `retrieve` and `delete`.

```ts
client.skills.create({ ...params })            // -> Skill
client.skills.retrieve(skillID, { ...params }) // -> Skill
client.skills.list({ ...params })              // -> SkillsPageCursor
client.skills.delete(skillID, { ...params })   // -> DeletedSkill
```